**`Grep(path)`, `Glob(path)` and `Write(path)` rules in Claude Code**

A Claude Code permission rule that gives a path other than `*` to `Write`, `NotebookEdit`, legacy `MultiEdit`, `Glob` or `Grep` is accepted, but no read, search or edit is ever matched against it. File permissions are checked against `Edit(path)` and `Read(path)` rules. This deny rule looks valid and still leaves Grep free to search the `docs` directory:

```json
{
  "permissions": {
    "deny": [
      "Grep(docs/**)"
    ]
  }
}
```

Replace such a rule with its `Read` or `Edit` equivalent, here `Read(docs/**)`.